Group Governance, the first part of SEP-2149, contains rules that apply to every Model Context Protocol (MCP) Working Group and Interest Group. A charter, the document in which an individual group defines its mission, scope and operations, cannot override these requirements. Some rules differ between Working Groups and Interest Groups, and each such difference is noted explicitly in the rules. SEP-2149 is a Specification Enhancement Proposal created on 2025-01-15. Its status is Final, so it shows the design as accepted without later changes.